**Triage in the monitoring loop**

Triage, in the Stage 6 monitoring loop of Claude Academy's AI-native SDLC playbook, is done by the service owner or on-call engineer. That person works through the queue of Claude's findings and chooses fix now, schedule or dismiss, routing product-facing findings to the product owner. Dismissals tune the control bands, the ranges around a metric's normal level, and help to reduce noise. When a fix ships, the team adds an eval for the incident to protect against such issues going forward.